**Q: The S&P Global digest slide has a monochrome palette, so the brand icons get rendered in gray too, don't they?**

They don't; brand icons keep their official color. In the funding-digest skill (S&P Global plugin, anthropics/financial-services repository), `simpleIconToPng` takes an icon from the `simple-icons` npm package and inserts a `fill` attribute built from `icon.hex` into the opening `<svg` tag. It then uses `sharp` to resize the image to 128×128 with `fit: 'contain'` on a transparent background (alpha 0) and writes a PNG.

```javascript
async function simpleIconToPng(icon, outputPath) {
    const coloredSvg = icon.svg.replace('<svg', `<svg fill="#${icon.hex}"`);
    await sharp(Buffer.from(coloredSvg))
        .resize(128, 128, { fit: 'contain', background: { r: 255, g: 255, b: 255, alpha: 0 } })
        .png()
        .toFile(outputPath);
}
```

Gray is used for the initial-based fallback logos.